**Decision guide: choosing a skill in TrueGradient Planning Analysis**

TrueGradient Planning Analysis, a plugin in the Claude plugin marketplace, divides planning work among separate skills. The cases below match four kinds of question to the skill that the plugin's listing describes for each.

**If the question is how well the forecast performed in past months,** the match is truegradient-forecast-accuracy. It measures TrueGradient forecast accuracy, bias or error trend, including whether the forecast systematically over- or under-forecasts. Its accuracy percentages are computed as 1 − WMAPE, where WMAPE is the error figure subtracted from one.

**If the question is what differs between two forecasts,** use truegradient-forecast-change. This skill compares two TrueGradient forecast families and reports exactly what changed. The frozen baseline versus the current operational forecast is one example of such a pair. The comparison takes place within one experiment.

**If the question is where forecast risk is highest,** truegradient-forecast-risk applies. It ranks products, SKUs, variants, categories, brands, channels or regions by the forecast risk they carry in TrueGradient, and it builds the ranking by combining stored data for accuracy, bias, volume contribution and trust_zone.

**If the question is about stock,** turn to truegradient-supply-inventory, which answers from TrueGradient inventory-optimization data. Stock on hand, total inventory, days of cover and stockout timing belong here, as do reorder plans, reorder points and quantities, safety stock and excess.